**`Content-MD5` header compared with the `md5` field**

`Content-MD5` is a header set by the Claude Compliance API's `/content` endpoint, which downloads the bytes of a file that the assistant created via tool use. It is base64 encoded per RFC 1864 and computed over the exact served bytes. The `md5` field returned by the sibling metadata endpoint, `GET /v1/compliance/apps/chats/generated-files/{claude_gen_file_id}`, differs in encoding and subject: it is a lowercase hex MD5 of the stored file, and it is null when no stored hash is available.